Workspace boundaries don't make an API key foreign under the Claude API restrictions on cloud sandboxes with `limited` networking. If a Claude Managed Agents (beta) session runs in one workspace and sandbox code holds a key from a different workspace of the same Claude organization, the key is not treated as another organization's. Every workspace of the organization that runs the session belongs to what the restrictions call "the session's organization".